**Q: If I put `"format": "email"` in the schema I give Claude Code's `--json-schema` flag, I'm guaranteed valid email addresses back, right?**

No. Claude Code accepts the `format` keyword in a `--json-schema` schema, so `"format": "email"` is valid and won't cause a schema error, but it treats `format` as an annotation only and doesn't enforce it. The keyword labels the field without making Claude Code check the value against it. If your script depends on well-formed addresses, check them yourself after the non-interactive run finishes.

Acceptance of `format` depends on your version. Before v2.1.205, Claude Code treated any schema that used `format` as invalid.